**Do batches and agents react alike when linked files are blocked?**

*We run nightly message batches and a Claude Managed Agents session, both using linked images. I figured both would fail loudly if our admin blocks links.*

Only the batch does. With the organization setting **Allow images and PDFs by URL** off, every request in a message batch that includes a `url`-sourced image or PDF gets an `errored` result. A Managed Agents session keeps going without the file, and that includes files sent before the admin turned the setting off.

Re-enabling the setting does not hand a dropped file back to the agent, so send it again in a new message. The setting is available only on the Claude API, Claude Platform on AWS, and Claude Models on Google Cloud (Anthropic managed).